**Can an activity listing be narrowed to one user or project?**

No. When the Claude Compliance API (Claude Enterprise only) sorts remote sessions by latest activity, organization is the only extra way to narrow them, and a user, project or creation-date filter earns a 400. Activity time bounds sent under the default creation-time sort get the same error. The first page can reach back at most 30 days, and these calls carry a separate rate limit. All of this describes `order_by=updated_at` on the remote session list, whose allowed filters are `organization_ids[]` and `updated_at.*`.